**The `invalid autoCompactWindow` debug message**

`invalid autoCompactWindow` is the text to search for in the Claude Code debug log when checking whether a subagent's `autoCompactWindow` value was ignored. That frontmatter field, available from v2.1.296, sets a token count at which one subagent compacts earlier, and it expects a plain integer of `100000` or more. Start Claude Code from your shell in debug mode, then search the log for the phrase:

```bash
claude --debug
```